**A warning on one laptop, an error in the pipeline**

Someone at an event-ticketing company archived a service account by hand. An administrator's `terraform plan` warns about it and offers a fix, while the CI pipeline's plan of the same configuration fails.

The Anthropic Terraform provider's usual response to an object deleted or archived outside Terraform is what the administrator saw: the next plan warns that the object is gone and proposes creating it again.

Three kinds of object are different: service accounts, workspace service accounts, and federation resources. For these, a federation profile or login that lacks the `org:admin` OAuth scope receives an error in place of the warning. A pipeline signing in through such a profile would fail this way. Planning with a federation profile or login that has `org:admin` avoids the exception and shows the proposal to recreate the account.